Unneeded vaults should come off before you finish setting up a Claude Managed Agents session for a server behind an MCP tunnel, a Claude Platform feature in research preview. Remove them under **Credential vaults** in the Claude Console's dialog box. For any vault you keep, tick the checkbox stating that you are authorized to use it. The last click both saves the agent you defined and opens the session, and it goes on the dialog box's **Create session** button.